**I thought the default workspace in a Claude organization had no ID at all. It never appears when my script lists workspaces.**

It has a `wrkspc_` ID like any other workspace. Your script misses it because the Admin API's List Workspaces endpoint returns the default workspace only when you pass `include_default=true`.

For a lookup without code, open the Workspaces page in the Claude Console at `platform.claude.com/settings/workspaces`. The **ID** column gives the identifier for each workspace, and the default workspace is listed there too. One likely cause of the confusion is reporting: the legacy Usage and Cost API shows `null` for the default workspace's `workspace_id`, while the Usage and Cost Analytics API reports its usage and cost under the real ID.